`not_found_error` with HTTP 404 and the two-word message `Not found` is the Claude Compliance API's reply to a request that lacks a credential it accepts. The request either had no API key or carried a key of the wrong type. The accepted key types are the Compliance Access Key (`sk-ant-api01-...`) and the Console Admin API key (`sk-ant-admin01-...`); a Developer API key (`sk-ant-api03-...`) is refused. Two endpoints respond to such requests with 401 `authentication_error` instead:

```text
GET /v1/compliance/organizations/{organization_id}/settings
GET /v1/compliance/organizations/{organization_id}/security_posture
```